A supplier who bids on a part without seeing its quality requirements has priced a different job from the one the plant needs. For that reason, the requirements a supplier must satisfy before being allowed to ship, known as quality clauses, should appear in the request for quote and not be left for the purchase order. They count as part of the price. This rule comes from `quality-clauses.md`, a reference file that supports the supplier-quote-request skill of Claude for Manufacturing, a plugin in the anthropics/claude-plugins-official GitHub repository.